Tomasz keeps his game engine in a repository managed with Jujutsu, and a colleague on another project uses Sapling. Both are version control systems with their own metadata directories. Tomasz wants to know whether searching his code in Claude Code, or autocompleting a file name, will pull in entries from that internal bookkeeping.

Claude Code keeps exclusion lists of VCS (version control system) directories that its search and completion features skip. Version 2.1.86 added two entries to those lists: `.jj`, which holds Jujutsu metadata, and `.sl`, which holds Sapling metadata. From that release on, the Grep tool and file autocomplete don't descend into either directory. For Tomasz and his colleague, running Claude Code 2.1.86 or later is what brings the exclusion.